**What do I need ready besides the code before submitting to Anthropic's directory for Claude?**

The Anthropic Software Directory Policy asks developers of MCP servers, Skill folders, plugins, apps, and similar Software to supply several supporting items:

- **Contact and support:** verified contact information and support channels for users who have product or security concerns.
- **Documentation:** how the Software works, its intended purpose, and how users can troubleshoot issues.
- **Test access:** a standard testing account with sample data, which Anthropic uses to verify the Software's full functionality.
- **Examples:** at least three working prompts or use cases that demonstrate core functionality.

Three examples is the minimum, and each one has to actually work.